**Stopping new sessions from using an environment in the Claude API**

Suppose a team has an environment named `python-data-analysis` and wants no further sessions created with it. Archiving the environment achieves this, because the Claude API does not allow archived environments to be used for new sessions. The operation that does it is Archive Environment, a beta endpoint. It is invoked with a POST to `/v1/environments/{environment_id}/archive`, where `environment_id` identifies the environment being retired from session creation.